**Isn't it circular to ask Anthropic's own `/inclusion` and `/consistency` endpoints to prove that Anthropic's log is intact?**

You aren't required to trust them. In the Access Transparency transparency log (beta, Claude Compliance API), those two proof endpoints exist for convenience. You take the hashes they return and check them against a signed checkpoint, the statement that commits to the log's size and root hash.

You can also skip them. Checkpoints, tiles of Merkle hashes and entry bundles of leaf bytes match the wire format of C2SP tlog-tiles exactly. That open specification lets a client fetch the hashes itself, and any inclusion or consistency proof can be computed from the tiles.